**Creating a profile for a customer who buys API access**

Some end customers purchase API access from the platform that serves them Claude. When such a customer is onboarded to Enterprise Frontier Safeguards (EFS), which is in beta on Claude Models on Google Cloud (Google managed), their user profile is created with the value `passthrough`. The field that carries this value is `access_type`. Developers working in Java or PHP write it as `accessType`, while those using C# or Go write `AccessType`.